**Keeping work in progress during a Claude Managed Agents key rotation**

Sessions running in Claude Managed Agents sandboxes on Kubernetes can lose their work in progress if an environment key rotation ends too soon. The session tokens that sandboxes received before the rotation came from the old key, and those sessions are cut off wherever revoking a key ends its tokens as well. The safe timing is to leave the old environment key valid while those sessions are active and to revoke it once they have all gone idle.